**Q: My app will send Claude images, and I also keep hearing about caching and some kind of deeper reasoning mode. Does the AWS-focused course on Claude Academy get into those, or do I need something else?**

All three appear in the learning outcomes of "Claude with Amazon Bedrock." By the end of the course, you should be able to configure and optimize Claude's advanced features, including extended thinking, vision capabilities and prompt caching. Vision capabilities match your plan to send images, extended thinking is the reasoning feature you heard about, and prompt caching is the name of the caching feature. The course is built around using Claude models through the AWS Bedrock API.